Evidence that an export run finished has to be assembled on the client side. For each run against Anthropic's Compliance API, write down where it started and ended (the starting cursor and the terminal `last_id`), how much it retrieved (the number of records exported), and when and how it closed (the run timestamp and the final page's `request-id`). This logging is needed because the API's list endpoints supply no checksum and no `total_count` field to compare against.